**Where does `effort` go in a Claude Managed Agents agent definition?**

*I know the Claude API has effort levels, but I'm new to Managed Agents and can't tell where the setting belongs when I define an agent. Next to the model? Somewhere on the session?*

It goes inside the `model` object. On July 22, 2026, Claude Managed Agents added support for setting an `effort` level on an agent's model configuration, and you pass it when you create the agent. This fragment shows the placement and leaves out the other fields of the request and of the `model` object:

```json
{
  "model": {
    "effort": "high"
  }
}
```

As an example of the values, Claude Opus 5, launched on July 24, 2026, supports `low`, `medium`, `high`, `xhigh`, and `max`, with `max` meant for capability-critical work.